**403 `permission_error` on Message Batches with customer token?**

*The same token works elsewhere on the Claude API. No error code in the response. Linked billing beta.*

Some endpoints don't accept a linked customer's access token, and Message Batches is one of them. Presenting the token on such an endpoint gets a `403 permission_error` with no error code. Send the request as your operator service account instead, which is the service account that operates your OAuth app. For batches, keep two Claude Platform linked billing rules in mind: requests in a batch must be billed to you, not to a customer, and an organization that Anthropic has limited to billing customers can't create batches.